About twice the expected output, thinking included, is the room to allow when Claude Sonnet 5.6 works with a schema through structured outputs or strict tool use (tools marked `strict: true`). The margin is needed because the tokens returned to you can be fewer than the output tokens the response used. In a Messages API request, you provide that room through `max_tokens`.